**The client's result for `roots/list` in MCP**

The `roots/list` result is what a Model Context Protocol (MCP) client returns when a server has asked for its roots, the filesystem locations the client considers relevant. In protocol version `2026-07-28`, which deprecates the Roots feature, the client retries its original request and puts the result inside `inputResponses`. The result holds a `roots` array:

```json
{
  "roots": [
    {
      "uri": "file:///home/user/projects/myproject",
      "name": "My Project"
    }
  ]
}
```